`Anthropic.Vertex` is the Anthropic C# SDK package for Claude Models on Google Cloud (Google managed). It is one of two NuGet packages for Google Cloud, and the two are told apart by who manages the offering. The other one, `Anthropic.GoogleCloud`, targets Claude Models on Google Cloud (Anthropic managed) and contains `AnthropicGoogleCloudClient`, a client that is in beta.